Files from one legal matter are off limits while working on another unless `Cross-matter context` is `on`. That rule applies when matter workspaces are enabled for the dsar-response skill in Anthropic's privacy-legal plugin. In that mode, outputs go to `~/.claude/plugins/config/claude-for-legal/privacy-legal/matters/<matter-slug>/` and the active matter's `matter.md` supplies context and overrides. With no active matter, Claude is instructed to ask which one applies, and the user answers by running `/privacy-legal:matter-workspace switch <slug>` or saying `practice-level`. In-house users have workspaces disabled by default, so for them the skill relies on practice-level context.